Before recommending an AI project that a portfolio company's management has already attempted without lasting success, Claude is supposed to learn the reason the earlier effort didn't stick. Only after that inquiry should the same idea be put forward a second time. This treatment of failed pilots as signal belongs to the ai-readiness skill, which Anthropic ships in the private-equity plugin of its financial-services repository on GitHub for scanning portfolios for AI opportunities.